Every month, the maker of a Mac menu-bar tool for rewording emails pays for a relay server whose only job is to hold an API key and pass requests to Claude. An iPhone version is next, and he would rather drop the relay than grow it.

App Attest fits this case. It lets an iOS or macOS app call Claude straight from the device. The app gets a short-lived access token for one workspace in the organization, so there is no key to create, copy, or rotate. To use it, he registers the app.

App Attest reaches Messages and token counting in that one workspace, which covers sending an email draft and getting a rewrite back. It is for iOS and macOS apps. A browser version of the tool should still call the Claude API through his own back end.